Helen leads sales at a four-person web design studio. She wants to know whether the deals in progress are enough to hit the studio's monthly number.

The business-pulse skill in Anthropic's Small Business plugin measures this as pipeline coverage: weighted pipeline divided by the monthly revenue target. The default ratings are green at 2x the monthly target or more, yellow at 1–2x, and red below 1x.

Suppose the studio's target is 20,000 and its weighted pipeline is 30,000. Coverage is 1.5x, which is yellow. A weighted pipeline of 40,000 would reach green, and anything under 20,000 would be red.

The result depends on the target, so the thresholds file marks it `# TODO: confirm target with owner`. Helen's studio should confirm that figure so the ratio reflects the real plan.